No setting level promises that a Claude response will contain a thinking block under adaptive thinking, where Claude determines its reasoning per request. What a developer can change is the frequency and the depth of that reasoning. The primary control for both on Claude Platform is effort. Choose an effort level before adding prompt instructions about thinking.